**Q: Do I need a per-model allowlist for `block_binding`, covering only Claude models with preserved thinking? Our chats escalate from one model to another.**

Usually not on that basis. Under the beta header `thinking-binding-controls-2026-08-01`, the Claude API accepts `thinking.block_binding` wherever the request's thinking type allows it. It can stay in every request along the route, provided each model accepts it with the type you send. A model lacking preserved thinking treats the object as a no-op, though it still reports model-check drops, which are blocks the current model cannot read. The thing to verify is the type: models that run the check take `adaptive`, `enabled` is a 400 on Claude Fable 5.2, Claude Sonnet 5.5's `"between_tools"` rejects the object, and `"disabled"` with it is a 400 everywhere.